How do the automated jobs in a freshly created repository learn which AWS account, region and hosted agent belong to this deployment? A graduate student setting up Anthropic's archived Long-Horizon Coding Agent demo for a lab project asks exactly that after uploading the workflow files.

The deployment checklist in LEARNINGS.md answers with GitHub repository variables, which are set in addition to the repository secrets. Four of them identify the deployment:

- `AWS_REGION` is the target region, and all 5 workflows use it.
- `AGENTCORE_AGENT_ID` is the ID of the AWS Bedrock AgentCore runtime, with a form like `claude_code_reinvent-XXXXXXXXXX`.
- `AWS_ACCOUNT_ID` is the 12-digit AWS account number.
- `APP_CDK_STACK_NAME` is the CDK stack name for the generated app.

The student fills each one in with values from the lab's own account.